A product marketer and four teammates are working on a launch, and each of them re-uploads the same brief and retypes the same tone guidance whenever they start a new conversation with Claude. Projects in Claude Enterprise handle this: a project's instructions and files persist for everyone the project is shared with, so the team sets them up once. Projects offer reuse similar to skills, with one difference that matters for consumption. A skill loads only when a task calls for it, while a project's context is present in each project conversation and is not loaded on demand. For the launch team, that means the brief and the guidance come along in every conversation inside the project, whether or not a particular question needs them.